An empty inbox doesn't mean Anthropic hasn't decided. If a colleague saved the new redirect URI on your live Linked billing app in the Claude Platform OAuth beta, the message usually goes to that colleague, just as a publishing decision usually reaches whoever published. After a publishing review, you can read the verdict without the email by opening the app's page in the Claude Console.